`tools`, like the other array fields `mcp_servers` and `skills`, is emptied in a Claude Managed Agents (beta) agent update by sending an empty array or null. Any array that is sent takes the place of the stored array entirely. The null value for `tools` differs by SDK:

| SDK | Null value for `tools` |
| --- | --- |
| Python | `None` |
| Ruby | `nil` |
| Java | `Optional.empty()` |
| Rust | `Nullable::Null` |
| Go | `param.NullSlice[[]anthropic.BetaAgentUpdateParamsToolUnion]()` |